**Q: In the Zoom plugin's Windows Custom UI example, the active speaker is always pinned to the top 70% of the window, isn't it?**

Only when there are gallery elements, meaning tiles for individual participants. In this Zoom Meeting SDK example from Anthropic's knowledge-work-plugins repository, an empty gallery lets the active speaker fill the whole window. Otherwise the speaker takes the top 70%, and the gallery elements split the bottom 30% into equal widths, each the total width divided by the number of elements:

```cpp
if (galleryElements.empty()) {
    RECT activeRect = { 0, 0, totalWidth, totalHeight };
    pActiveElement->SetPos(activeRect);
} else {
    int activeHeight = (int)(totalHeight * 0.7);
    RECT activeRect = { 0, 0, totalWidth, activeHeight };
    pActiveElement->SetPos(activeRect);

    int elemWidth = totalWidth / (int)galleryElements.size();
    for (int i = 0; i < galleryElements.size(); i++) {
        RECT r = { i * elemWidth, activeHeight, (i+1) * elemWidth, totalHeight };
        galleryElements[i]->SetPos(r);
    }
}
```